Gwen, Curative's provider-contracting agent built on Claude, works in isolated runs: each run sees one provider and keeps no memory across deals. The health insurer's sales agent, Brad, is designed differently and does keep memories, an approach Curative says works but needs care. CEO Fred Turner explained the risk: "You can end up making notes that are wrong and then get into these doom loops, where it has a bad memory that can never be cleared." Curative's resulting advice is to keep each run isolated.